**For notebook feedback, the claude-cookbooks `review-pr` command points to cells by number, like "cell 7", right?**

It does the opposite. The guidelines in the `review-pr` slash command (anthropics/claude-cookbooks) say that for Jupyter notebooks, a review should reference code snippets instead of cell numbers. For other files, it asks for specific file:line references where possible. Actionable items are written as checkboxes, with the stated purpose of letting authors track their progress. The command's template shows both reference styles:

```
- [ ] `file.py:42` - Description of issue or required change
- [ ] `notebook.ipynb` (in cell with `some_code = ...`) - Description
```